**Q: Yesterday Remote Control worked with no prompts, and this morning my phone wanted Face ID. My coworker had to sign in all over again in her browser. Why the difference?**

That's how Trusted Devices behaves for Claude Code Remote Control. Once a sign-in ages past 18 hours, the next Remote Control interaction shows a single Face ID, Touch ID, Windows Hello, or passkey prompt, unless claude.ai accepts a device-bound sign-in from the browser. You refresh by confirming presence that way or by signing in again.

Confirming in a browser or the desktop app needs a passkey on your account that works on that device. Without one there, you sign in again, which likely explains your coworker's experience. On a phone, members without biometrics also sign in again.